API coverage for adaptive thinking, Claude's per-request choice of whether and how long to reason, varies by platform. The Claude API, Claude Platform on AWS, and Claude Models on Google Cloud (Anthropic managed) each offer it through the Messages API and through Managed Agents. Amazon Bedrock and Amazon Bedrock (bedrock-runtime) list it for the Messages API alone.